A supervising attorney reviewing a transfer note for a housing case sees a filing date and a list of past client calls. He wants to check them and asks where that information came from.

Handoff memos in the legal-clinic plugin (Claude for Law School Clinics), part of Anthropic's claude-for-legal GitHub repository, are the end-of-semester write-ups for students who inherit a case. Two of their parts are pulled from other files. Pending deadlines are pulled from `deadlines.yaml`. The communications history is pulled from the case's log:

```
client-comms/[case-id]/log.md
```

Here `[case-id]` is the case's identifier, the same one used in the memo's file name. To check the filing date, he opens `deadlines.yaml`. To check the calls, he opens `log.md` in that case's folder under `client-comms/`.